**Q: My week-over-week job for Claude Enterprise gave slightly different totals when I reran it over the same dates. Did I break something?**

Probably not. In the Usage and Cost Analytics API, cost for recent days isn't final and can still change, and the last day of a range might be partial. A partial day can distort the recent week when you compare it with the week before.

To leave that day out, move both dates 1 day earlier. A range of `2026-06-09` to `2026-06-23` becomes this in Python:

```python
client = anthropic.Anthropic()

cost_rows = client.beta.organization.analytics.cost.list(
    starting_at="2026-06-08T00:00:00Z",
    ending_at="2026-06-22T00:00:00Z",
    time_bucket_width="1d",
    actor_types=["user_actor"],
    group_by=["actor"],
    limit=1000,
)
```

Shifting `starting_at` along with `ending_at` keeps the window at 2 weeks.